# Troubleshooting: events missing or refused in the MCP Inspector CLI

These entries cover `events/list` and `events/poll` in the MCP Inspector CLI. Both methods belong to the Events extension, which requires the 2026-07-28 protocol or later and a modern connection (`--protocol-era modern`).

**An event type you expected is not in the list.** Run the listing and look at `excluded`:

```bash
mcp-inspector --cli https://example.com/mcp --protocol-era modern --method events/list
```

The command already covers all pages, so paging is not the cause. Types with invalid `x-mcp-header` annotations are dropped from the list and named under `excluded`.

**`events/poll` exits `1` with a usage error.** Three conditions on the event type produce this: the name given to `--event-name` is unknown, the type is one of the excluded ones, or the type doesn't offer poll delivery.

**An argument arrived with a different type than you typed.** The CLI tries to JSON-parse each `--event-arg` value, and only a value that fails to parse is sent as text. A value such as `1` therefore goes out as a number.

**The poll returns none of the earlier events.** Check whether `--cursor` was passed. Without it, the poll begins from now and anything earlier is not returned. Pass the `cursor` from the previous result as `--cursor`.

**The command returns once and stops.** That is the intended behavior: `events/poll` is one request, and a script keeps polling by feeding each `cursor` into the next call.

**You want events pushed to you.** Push delivery is `events/stream`, a long-lived subscription that the one-shot CLI doesn't offer as a method. Run `mcpdo events/stream` with the mcpdo connection client instead.